Noon in the business owner's local timezone is the default posting time when the owner has not asked for a different one. Whatever time is chosen has to lie in the future at the moment the API call is made, and it is written in ISO 8601 format with the timezone offset included. These rules govern `scheduledAt`, the scheduling field of a HubSpot social post, under the social-content-engine skill in Anthropic's Small Business plugin.